**Acknowledging stdin messages in a Claude Code JSON stream**

A program that writes user messages to Claude Code on stdin may want an acknowledgment of them. Claude Code can send most of those messages back on stdout for that purpose, so the program shouldn't expect an echo for every one. Both input and output must be in `stream-json` format, and the flag that enables the echo is `--replay-user-messages`:

```bash
claude -p --input-format stream-json --output-format stream-json --verbose --replay-user-messages
```